A product manager at a furniture retailer wants to show leadership a new checkout flow that looks like the company's real site, and no engineer has time this sprint. Bolt, the app-building tool from StackBlitz, has a capability aimed at this: a design system agent, built on the Claude Agent SDK and described in Anthropic's case study as Bolt's newest capability. A design system is a company's set of guidelines, typography, spacing, layout and components. The agent lets product managers and designers generate prototypes that are production-ready and on-brand without writing code. The manager has the company's design system generated in Bolt, selects it, describes the checkout flow in natural language, and gets output that follows the company's own components.